# The Windows Message Loop in Zoom SDK Callbacks

A callback is a method that the SDK calls on an object that the app has registered. In the Windows authentication guide of the Zoom plugin (partner-built, in Anthropic's knowledge-work-plugins repository), an app waiting for a Zoom Meeting SDK callback must keep processing Windows messages while it waits.

Proxy detection shows the pattern. The app includes `network_connection_handler_interface.h` and writes a subclass of `INetworkConnectionHandler`, named `MyNetworkHandler` in the example. It overrides `onProxyDetectComplete()`, `onProxySettingNotification(IProxySettingHandler* handler)` and `onSSLCertVerifyNotification(ISSLCertVerificationHandler* handler)`. The first of these sets the flag `g_proxyDetected`, and its arrival marks the point at which authentication can safely begin. Registration and waiting look like this:

```cpp
INetworkConnectionHelper* networkHelper = nullptr;
CreateNetworkConnectionHelper(&networkHelper);

if (networkHelper) {
    networkHelper->RegisterNetworkConnectionHandler(new MyNetworkHandler());

    while (!g_proxyDetected) {
        MSG msg;
        while (PeekMessage(&msg, NULL, 0, 0, PM_REMOVE)) {
            TranslateMessage(&msg);
            DispatchMessage(&msg);
        }
        std::this_thread::sleep_for(std::chrono::milliseconds(100));
    }
}
```

Every pass of the outer loop handles pending messages with `PeekMessage` (using `PM_REMOVE`), `TranslateMessage` and `DispatchMessage`, and then pauses for 100 milliseconds.

Authentication depends on the same kind of loop. For the symptom of waiting forever with no callback, the guide names three causes and ranks the missing Windows message loop as the most common, alongside network or firewall blocking and an invalid JWT (JSON Web Token) format. A single line of output in the authentication callback tests for the problem:

```cpp
void onAuthenticationReturn(AuthResult ret) override {
    std::cout << "CALLBACK FIRED! Result: " << ret << std::endl;
}
```

An app that never prints "CALLBACK FIRED!" is, according to the guide, not processing Windows messages.